Every time the coordinator of a small-town food pantry looks for funding, she lands on the same large, well-known programs. She suspects that smaller donors exist close to home, but she has no way to locate them.

The Claude marketplace listing for the Granted plugin addresses this gap. It says that most databases cover the big programs, and that Granted also surfaces the "long tail," its term for less visible funding. The listing names three kinds: niche state grants, small family foundations and hyper-local opportunities. It claims that nonprofits never find these because no single database indexes them all.

For the coordinator, the practical step is to add Granted to Claude and describe the pantry and its town in natural language, which is how the listing says the search works. The comparison with other databases is the listing's own.